Marco's travel-booking bot crashed overnight with a missing-key exception. His parser expected a list of found functions every time Claude searched its toolbox, and one response had no such list.

That response, from the Claude API's beta Create a Message endpoint (`POST /v1/messages`), contained a `tool_search_tool_result` block whose `content` was the error variant. The error object has type `tool_search_tool_result_error`, and its `error_code` is one of four values: `invalid_tool_input`, `unavailable`, `too_many_requests` or `execution_time_exceeded`. It also has `error_message`, which may be a string or may be null.

Marco's fix, in plain JavaScript over the parsed JSON block:

```javascript
const c = block.content;
if (c.type === "tool_search_tool_result_error") {
  console.warn(c.error_code, c.error_message ?? "(no message)");
} else {
  handleReferences(c.tool_references);
}
```

Here `handleReferences` is his own function, which now runs only for the success variant, `tool_search_tool_search_result`.